Marisa runs a small secondhand bookshop and wants to collect titles and prices from other shops' websites each week. She uses Claude Code for odd jobs but has never written a web crawler, and she would like to describe what she wants in ordinary sentences and get working code back.

The Claude plugin marketplace lists a plugin for this: Zyte Web Data, also titled Zyte Web Data for Claude Code. According to its listing, it turns plain-English prompts into production-ready Scrapy spiders. A spider is a program that crawls a site and pulls out data, and here it is built as a Scrapy project. Marisa starts one by running the plugin's `/scrape` command, followed by a URL and a description of the fields she wants extracted.